A veterinary clinic's intake chatbot handles refusals by sending the conversation to a backup Claude model. The developer read that refusals can include a token that lowers the retry's cost, yet the refusal responses have no such field at all. The beta header is set only in the retry function.

The header is on the wrong request. Fallback credit, which credits a retry for what the refusing model read from its cache, is in beta on Claude Platform. Its beta has to be on the first request, the one that ends up refused:

```text
anthropic-beta: fallback-credit-2026-07-01
```

Adding it there is the fix for a missing field. Keep it on the retry too, because a beta sent on only one of the two requests can fail the match between them. For refusals already received without a token, retry without one.